**Searching the connectors directory for Stripe's wallet**

A search of the connectors directory for Stripe's digital wallet turns up no listing for it, and the reason is that the wallet comes built into Claude Duet. The way in is the avatar in Claude Duet: from there the user picks the option to connect payments and chooses Link. Signing in to a Link account and approving access finishes the setup. This is possible for US users on Pro or Max plans with a US payment method, while Claude Duet is a research preview.